Integrating new single-cell data (the query) while keeping a reference's structure intact is one of four capabilities that the scvi-tools skill in Anthropic's bio-research plugin attributes to a single method. The other three are placing new data onto an existing reference atlas, adding new batches or studies to a model, and doing transfer learning with no full retraining. That method is scArches, whose name abbreviates single-cell architecture surgery.